The `content` attribute of a Claude API response in the Anthropic Python SDK is a list, not a string. Each element that `client.messages.create` puts there is a content block object, and the possible classes include `TextBlock`, `ThinkingBlock` and `ToolUseBlock`. Since the elements can differ in kind, code should inspect a block's `.type` first and access `.text` only afterwards, when the type is `"text"`.

```python
for block in response.content:
    if block.type == "text":
        print(block.text)
```